**Having credit that can't cover an app's charges**

An organization can hold Anthropic credit and still be unable to spend it on Claude API requests that an app bills to it. A startup funded with credits from Anthropic's startup, VC, or partner programs is in that position. So is a customer relying on the monthly API credits included with a Claude Max, Ultra, or Team plan, which are among the promotional credits that don't count. The restriction comes from Linked billing, the Claude Platform OAuth feature in beta that lets customers pay for usage in another company's product.